Daniel, a freelance developer, has sketched a trip-budget panel that he wants to appear inside Claude. He has heard that repeated requests leave duplicate panels active, so he plans to write the "only the latest one works" logic first, before any server or widget code exists.

He is starting one step too late in the sequence. The logic he wants is MCP App instance supersession, in which older widget copies disable themselves after comparing server-minted keys over a `BroadcastChannel`. It assumes that he has already registered a UI resource and a tool, and created an `App` instance from `@modelcontextprotocol/ext-apps`. In TypeScript, creating the instance looks like this:

```ts
import { App } from "@modelcontextprotocol/ext-apps";

const app = new App({ name: "cart-demo", version: "1.0.0" });
```

If those pieces are missing, the ext-apps SDK Quickstart is where to begin, and supersession gets added afterward.